**When the person who signed off leaves**

The developer who handled security reviews at a podcast-hosting startup is moving on, and her account is about to be deleted. Her replacement worries that every control she signed off on in claude.ai will vanish with the account.

Those records are attestations on the Security posture page in claude.ai. Each has fields, which include the control, the value, the dates, and the account of the person who attested. Each can also have a comment, the written answer saved with it.

Deleting the account of the person who attested does not delete the attestation. Anthropic keeps the fields without that person's account, and it keeps the comment. The replacement still has the stored value and the written answer, but the fields no longer include her account.